A skill marked **Caution** in a Claude Enterprise organization can be used, but its banner advises the member to do so only if they trust where it came from. That mark corresponds to the **Warning** result. A skill that shows up after its scan with no message received **Pass** and is usable too. Both are outcomes of skill and plugin security scanning, which checks new versions for signs of misuse.